**`day: date`, `hour: int` and `read_only_hint` in a generated tool definition**

The type hints `day: date` and `hour: int` on a tool function tell the MCP Python SDK which types to put in the tool definition that Claude receives. `day: date` turns into a string in date format, and `hour: int` turns into an integer. The decorator argument `ToolAnnotations(read_only_hint=True)` also carries over, with its key renamed to `readOnlyHint`:

```json
{
  "inputSchema": {
    "type": "object",
    "properties": {
      "day": {"type": "string", "format": "date"},
      "hour": {"type": "integer"}
    }
  },
  "annotations": {"readOnlyHint": true}
}
```

This excerpt omits the definition's other fields.